**"Hosting your agent" (Claude Cookbook, May 22, 2026)**

"Hosting your agent" is a Claude Cookbook notebook, published May 22, 2026, that takes a single Python research agent built with the Claude Agent SDK and deploys it three ways: on Docker, on Modal and on Kubernetes. The agent code, the container image and the HTTP interface are the same at every tier. Only the operational machinery around the container differs. Its central point is that once an agent has been containerized behind a stable interface, picking a host becomes a deployment decision rather than a rewrite.